The Anthropic SDK for PHP needs a PSR-18 HTTP client in order to work with the Claude API. PSR-18 is the PHP-FIG standard for HTTP clients in PHP. A project that already has such a client installed meets the requirement. A project without one can add Guzzle through Composer:

```sh
composer require guzzlehttp/guzzle
```

This step is separate from installing the SDK package itself, `anthropic-ai/sdk`.